**How reliable browser use element references are**

The browser use tool (`browser_toolset_20260801`) on the Claude API lets Claude target page elements by reference, an identifier like `ref_3`, but those references are best-effort. Three kinds of highly dynamic page might not expose stable ones: virtualized lists, interfaces rendered on a canvas, and pages that re-render as they scroll. On those pages, supported models such as Claude Opus 5.6 and Claude Sonnet 5.6 fall back to taking screenshots and clicking by coordinate.